**I'm using the Zoom plugin for Claude and need to pull who signed up for an event. Which Zoom Events endpoints cover that?**

The Zoom Events API reference in the partner-built Zoom plugin for Claude (`skills/rest-api/references/events.md` in anthropics/knowledge-work-plugins) has a Registrants tag with two operations. Both use GET, and both are relative to the base URL `https://api.zoom.us/v2`:

```
GET /zoom_events/events/{eventId}/registrants
GET /zoom_events/events/{eventId}/sessions/{sessionId}/attendees
```

The first lists an event's registrants and has the operation ID `getRegistrants`. The second, `getSessionAttendeeList`, lists the attendees of one session and needs both the event ID and the session ID. Scopes are defined per operation, so check the Zoom API Hub operation page for the exact ones before implementing.